The operations lead at a small translation agency reviews two internal tools built on Claude and wants both to be quicker and cheaper. One sends the same long style guide with every job. The other handles one-off customer emails that never repeat.

Prompt caching, which saves Claude's processing of an input and reuses it on later requests, helps the first tool. Requests that use cached content execute more quickly, and the processing that reuses cached work costs less. The initial request writes to the cache, and follow-up requests read from it.

The email tool gains nothing for content that is new every time, because caching is only useful when exactly the same content is sent repeatedly. For the style guide tool, jobs also need to come close together: the Claude Academy course "Claude with Google Cloud's Vertex AI" says the cache lives for 5 minutes.